The `"fresh"` value of Claude Code's `worktree.baseRef` setting, which is the default, bases new git worktrees on the remote's default branch, and Claude Code keeps `origin/HEAD` current for it. If the repository has gone unfetched for the last 24 hours, Claude Code fetches the default branch. A failure or timeout makes the worktree start from the locally cached ref. The fetch never pauses for terminal input, and it's counted as failed whenever git or ssh would ask for a password, a key passphrase, or confirmation of a new SSH host.